To tell the Claude API which pending organization invite to delete, a client puts that invite's ID into the URL path. The Delete Invite endpoint has exactly one slot in its path for a variable value, found at the end of `/v1/organizations/invites/{invite_id}`. That slot takes a string, the ID of the Invite, and the path parameter is named `invite_id`. In a shell command it can be filled from a variable, as in `https://api.anthropic.com/v1/organizations/invites/$INVITE_ID`.